**What a holder of `complianceReviewItems.get` can see**

Holding `complianceReviewItems.get` on Claude Models on Google Cloud (Anthropic managed) means being able to read flagged messages: both the prompts and the responses. The permission authorizes one Safety Cases API route, `GET /v1/compliance/review/items/{id}`. Its effect is not limited to one workspace but extends to every workspace in the organization. Although it is a read-only `get` permission, `roles/claude.viewer` and `roles/claude.user` lack it, and `roles/claude.admin` is the only predefined role with it.